Hannah manages operations for an auto repair shop, and the owner asked her whether hooking their phone system up to Claude would let it only read things or also make changes. The shop uses Quo, a business phone system, and the Quo plugin listing in the Claude marketplace names nine tools, meaning the actions the plugin makes available to Claude:

```
send-message
create-contact
update-contact
fetch-call-transcripts
fetch-messages
list-users
list-inboxes
list-contacts
get-contact
```

Going by the names, six of them retrieve information: fetch-call-transcripts, fetch-messages, list-users, list-inboxes, list-contacts, and get-contact. The remaining three, send-message, create-contact, and update-contact, send or change something. Hannah can tell the owner that the Quo plugin includes tools for both reading and acting.